**URL rejected, Private or internal IP, and Transport error**

"URL rejected", "Private or internal IP" and "Transport error" are **Test connection** results in Claude Enterprise Inference hooks that concern reaching the AI security server.

* "URL rejected" means the URL failed a structural check. Use an `https://` URL on port 443.
* "Private or internal IP" means the URL's host is a private or internal IP address, an IPv6 address, or `localhost`. Use a publicly routable host.
* "Transport error" means DNS resolution, the TLS handshake, or the connection failed, or the hostname resolves to a private address.